**The `Average` column for ranking Promptfoo providers**

The `Average` column ranks providers, the model configurations under test, in the July 2024 Claude Cookbook guide on Retrieval Augmented Generation (RAG). The Python code starts from a pandas DataFrame `df` of Promptfoo evaluation results with `provider`, `prompt` and `score` columns. It takes the mean score per provider and prompt, unstacks prompts into columns, fills NaN with 0 and averages each row. `idxmax()` and `idxmin()` then name the best and worst providers.

```python
result = df.groupby(["provider", "prompt"])["score"].mean().unstack()
result = result.fillna(0)
result["Average"] = result.mean(axis=1)
best_provider = result["Average"].idxmax()
worst_provider = result["Average"].idxmin()
```